**Q: What goes under "Notes on confidentiality" in an ip-legal matter file?**

In the ip-legal plugin of Anthropic's claude-for-legal repository, every matter carries one of three confidentiality levels: standard, heightened or clean-team. The "Notes on confidentiality" section of the matter-workspace skill's `matter.md` template is where the two higher levels are explained. For a heightened or clean-team matter, it records three things: why that level applies, who may see the matter files, and whether cross-matter context is permissible even if it is globally on. The last item refers to the `Cross-matter context:` flag in the practice-level CLAUDE.md, which controls whether a skill may read files from other matters' folders.